Live and historical prices for stocks, ETFs, crypto and commodities, the current state of a portfolio, open positions, account balances, and the positioning of Popular Investors are all topics an etoro customer can raise in a conversation with Claude. What makes those questions possible is the etoro connector, the official integration listed on the Claude marketplace, which connects the customer's etoro account to Claude.